**`HTTPS_PROXY` on runners behind the Agent Proxy**

`HTTPS_PROXY` stays unset on Claude Code self-hosted runners that operate under the runner egress rule, the rule that limits what runners can reach. Each runner needs a direct path to the self-hosted Agent Proxy, which is in public beta. A corporate egress proxy must not carry the traffic from runners to the Agent Proxy.